**Will `created_by` show my name on a plugin that I upload with an admin API key?**

It will show the key. In the Claude Enterprise Plugins API, a plugin or plugin version created with an API key has that key's `api_actor` in `created_by`, including its `apikey_` ID. This is the same actor that the Compliance API Activity Feed (the organization's event log) attaches to the key's writes, so you can line up a plugin's creator with its feed events by that ID.

Versions that come in from a Git synchronization are attributed differently. Their `claude_plugin_version_created` events on the Activity Feed name a `system_actor` rather than an API key.